Rafael runs IT for a consulting firm and is bulk-adding a large incoming class of analysts to one shared Workspace. Partway through the list, his script begins getting HTTP 400 replies, although the request bodies have the same shape as the ones that succeeded.

His script calls the Claude API's Create Workspace Member endpoint, a beta organization endpoint at `POST /v1/organizations/workspaces/{workspace_id}/members`. One failure specific to this endpoint comes with HTTP status 400 and the error code `workspace_member_limit_exceeded`. The code appears as the value of `error.details.error_code` in the response body.

Since the endpoint can also return general HTTP errors, the status alone doesn't identify the cause. Rafael changes the script to read `error.details.error_code` on any failed call. When the value is `workspace_member_limit_exceeded`, the script stops and prints which analysts have not yet been added.